**Q: The gap between my old and new Claude API setups was tiny, so I wrote "no change" in the ticket. My lead objected. Why?**

Your lead is probably separating two different findings. Start by finding the noise: run the current setup twice on the eval, and take the gap between those two runs. Suppose the unchanged setup differs from itself by 0.4 seconds and your change moved the wait by 0.2 seconds. That difference is inside the noise, so the accurate verdict is "can't tell".

"No change" claims that the effect is absent. "Can't tell" says only that this measurement couldn't distinguish the effect from run-to-run variation. It is a legitimate result to report.